Interrupting at the budget cap is not a way to end dynamic workflow runs in a Claude Managed Agents session. With a run open, the budget has already paused it by then, and the `user.interrupt` ends no run. A client can follow each affected run through a pair of events. The pause caused by the budget produces `workflow_run.status_idle`, and the later return to work produces `workflow_run.status_running`.